The files for Dana's fundraising drive are scattered: strategy notes on the desktop, the charity's brief template in downloads, brand guidelines in an old email. She wants the finished brief to end up beside the material it came from.

A working folder in Claude Cowork does that. It is a folder on her computer that Claude reads from and writes to. Dana drags the three files into one place:

```
Campaigns / Spring-Launch
  strategy-notes.docx
  brand-guidelines-2026.pdf
  brief-template.docx
```

She then gives Claude access to that folder in the Claude desktop app. When she asks for a campaign brief and kickoff deck, Claude takes its context from the notes, template and guidelines, and writes the formatted brief and the deck back to the folder, next to the source files. The campaign folder is complete from day one.